**Three blocks for a Bedrock agent tool's permission policy**

Three options exist for the policy that decides between auto-approval and confirmation of a tool's calls on a Managed Agents agent on Amazon Bedrock. The Anthropic Terraform provider expresses each one as an optional block, and for the `bash` and `edit` tools those blocks have no nested fields in the schema. Their names are `auto`, `always_ask` and `always_allow`. They sit in the `permission_policy` of `agent_toolset_20260401` tools, including `bash`, `edit` and `glob`, on the `anthropic_beta_bedrock_agent` resource.

```terraform
tools = [{
  agent_toolset_20260401 = {
    configs = [{
      bash = { permission_policy = { always_allow = {} } }
    }]
  }
}]
```